# Reference card: `auth:`, `baseURL:` and `serverTools:`

`ClaudeLanguageModel` is the model type in Claude for Foundation Models, the beta Swift package for Apple's Foundation Models framework on the iOS 27, macOS 27, visionOS 27 and watchOS 27 betas.

| Setting | Example | Purpose |
| --- | --- | --- |
| Proxy auth | `.proxied(headers: ["X-App-Token": "..."])` | Headers sent on every request so that your proxy can authorize the caller |
| Proxy auth, no headers | `.proxied(headers: [:])` | A proxy that requires none |
| Proxy address | `baseURL: URL(string: "https://api.example.com/claude")!` | Passed apart from `auth:` |
| Server tools | `serverTools: [.webSearch(maxUses: 5), .codeExecution]` | Tools that Anthropic runs |
| Site filter | `domains`: `.allowing([...])` or `.blocking([...])` | Optional on `.webSearch` and `.webFetch` |
| Use cap | `maxUses` | Optional on the same two tools |

**The proxy's job.** With `.proxied`, a production app carries no Claude API key. Your relay accepts standard Messages API requests, adds `Authorization: Bearer <credential>` on the server, and forwards them to `https://api.anthropic.com`. The credential may be a Workload Identity Federation access token or a Developer API key. The `headers` dictionary is for your relay's own check of the caller and is not where the Claude credential goes.

**Scope of the tool list.** Server tools are a property of the model because `LanguageModelSession` is Apple's type. One instance has one set, so an app whose conversations differ builds several:

```swift
let researcher = ClaudeLanguageModel(
  name: .sonnet5,
  auth: auth,
  serverTools: [.webSearch(maxUses: 5)]
)
let calculator = ClaudeLanguageModel(
  name: .sonnet5,
  auth: auth,
  serverTools: [.codeExecution]
)
```

Each conversation's session then receives the instance that suits it as its `model:` argument.